**My `.claude/security-patterns.yaml` works on my laptop but seems to be ignored on a teammate's machine. We both have the Claude Code security-guidance plugin. What should we check?**

Check whether PyYAML is importable there. The YAML forms of the custom patterns file, which adds rules to the per-edit string match, require PyYAML, and the plugin does not install it for you.

Three file names are read, all with the same schema: `.claude/security-patterns.yaml`, `.claude/security-patterns.yml`, and `.claude/security-patterns.json`. Renaming to `.yml` won't help, since that is still YAML. JSON works on any Python install, so converting the rules to `.claude/security-patterns.json` removes the PyYAML dependency for everyone.